"Do we pick the encryption key when we create the workspace, or afterward?" asks a developer at a bike-rental app, who is about to add a Claude workspace for a new route-suggestion feature. The company's AWS KMS key already has a policy condition that lists which workspaces may use it.

Afterward is the answer. When an AWS KMS key used as an Anthropic customer-managed encryption key (CMEK) is limited to specific workspaces, the policy names each workspace by its compartment ID, and that ID must be added before the key is attached. For a new workspace, the order is:

1. Create the workspace without the key.
2. Copy its compartment ID from the Data retention page in the Claude Console, or read `compartment_id` from the Get Workspace endpoint.
3. Add the ID to the key policy in AWS KMS.
4. Attach the key to the workspace.